**`allowed_tools` / `allowedTools`**

`allowed_tools` (Python) and `allowedTools` (TypeScript) is the Claude Agent SDK option that auto-approves the tools it lists. With this value, the three tools run without prompting:

```
["Read", "Glob", "Grep"]
```

Exceptions exist, such as reads from network paths. The option doesn't remove anything: tools missing from the list remain available to Claude. A call to an unlisted tool that needs approval falls through to the permission mode and the `canUseTool` approval callback.